**Keep or revert, decided by luck**

If the most an edit could possibly add is less than the eval's noise floor, the next run cannot show whether the edit worked. Chance then mostly determines whether it stays in the Claude-powered app or gets rolled back. Repeat this over several rounds of hill-climbing and whole eval passes are spent with no knowledge gained. Edits of this size are listed among the loop's failure modes as changes too small to see.